**I still have the Claude Code installer's output on screen. How can I tell from it whether it set up my PATH or left that to me?**

Look for one of two lines. PATH is the list of directories your shell searches for programs.

If you see `Added to PATH`, the Claude Code installer updated it for you. Do what the `Next:` line says, such as opening a new terminal.

If you see `Setup notes:`, there is a fix for you to apply. It's printed with this message on macOS and Linux:

```
Native installation exists but ~/.local/bin is not in your PATH.
```

On Windows the message reads:

```
Native installation exists but C:\Users\you\.local\bin is not in your PATH.
```

Follow the fix shown alongside that message.